Who manages the account and the data of someone using Claude through a university's Claude for Education partnership? That responsibility sits with one designated role in the university's organization. The role covers both the account itself and all data associated with it, and Anthropic calls the person who holds it the Primary Owner.